**Questions and answers: finding and dating a wallet's settings in TRES**

These answers draw on tres-settings-management, a skill in the TRES Finance plugin for Claude Code that works through the TRES MCP GraphQL API.

*I have a wallet address. What do the platform settings mutations need?*
They need an `internalAccountId`. Query `internalAccount(identifier: "0x...") { results { id name identifier parentPlatform } }` and pass the `id` from the response.

*Why is a platform missing from the `platformSettings` results?*
That query covers only platforms and accounts with explicit overrides. Anything left wholly on defaults is not listed.

*What does a listed entry contain?*
It has `settingsId`, `platform` and `internalAccountId`, plus an inner `platformSettings` object holding fields like `commitStrategy`, `calculateBalanceDiff`, `minLastSyncedAt` and `maxToDate`. The complete field list comes from `introspect("PlatformSettingsObjectType")`.

*How can I narrow the search?*
Use any mix of four optional arguments. A chain or exchange goes in `platform` (type `Platform`) and a wallet in `internalAccountId` (`Int`). If you know the whole storage key, `settingsId` (`String`) matches it exactly. If you know only a fragment, `settingsId_Icontains` (`String`) does a partial match; "ethereum", for instance, matches "ethereum_714128".

*What format does a sync date take?*
DateTime arguments to `setPlatformSettings` must be ISO 8601 with the timezone stated, as in this call scoped to one wallet:

```graphql
mutation {
  setPlatformSettings(
    platform: ARBITRUM
    internalAccountId: 714128
    minLastSyncedAt: "2025-01-01T00:00:00+00:00"
  ) {
    settingsId
    platformSettings {
      minLastSyncedAt
    }
  }
}
```